More than 100 calls to `get_stock_level` and `get_sales_velocity` were made by the original StockPilot agent on F1, one of the workshop's eval tasks. The `forecasting` skill swaps that loop for a single command whenever many SKUs must be swept together, the daily low-stock check being its example:

```bash
python .claude/skills/forecasting/batch_days_of_cover.py 20
```

What comes back is JSON listing the 20 most urgent SKUs in order of days-of-cover. The script doing the work is `batch_days_of_cover.py`, which sits in the skill's own directory.